**Saving from Claude to SharePoint and OneDrive: what changed and what stayed the same**

An entry in Anthropic's Claude changelog, titled "Claude now saves files to SharePoint and OneDrive faster," describes a change in how a file's contents are provided when Claude saves to either destination. The changelog lists it under the Claude product and the Plugins feature. Setting the earlier arrangement beside the new one shows that one part of the save changed and another did not.

| Aspect of a save | Earlier arrangement | With faster file saving |
|---|---|---|
| Who produces the file's contents | Claude typed them out | The Claude app can supply them |
| Time to finish | Included Claude writing out the contents | Shorter, because Claude doesn't have to write them all out |
| Route the save takes | The connector's write tools | Still the connector's write tools |

The first two rows are cause and effect. Once the Claude app can hand over the contents, Claude is spared from writing all of them, and Anthropic gives this as the reason that saves finish sooner.

The third row marks the limit of the change. The connector is Claude's link to SharePoint and OneDrive, and its write tools are the tools through which a save is made. On this point the changelog says, "Saves still go through the connector's write tools."

Faster file saving is generally available for eligible organizations on Claude Team and Enterprise plans.